# Timeline: When Each Earnings Document Dates From

The materials that the earnings-analysis skill tells Claude to gather can be arranged around one anchor, the earnings release date. The skill belongs to the earnings-reviewer plugin in Anthropic's financial-services repository.

**Four quarters earlier.** Results for the same quarter last year serve the year-over-year comparison.

**About 90 days earlier.** The prior quarter's earnings release supplies the quarter-over-quarter comparison.

**At the last coverage report.** If the company was previously covered, the last earnings update or initiation report holds the prior estimates for this quarter's metrics.

**Before the announcement.** Consensus estimates, needed for beat/miss analysis, must come from this window. The skill names Bloomberg, FactSet, Refinitiv and Yahoo Finance, and it says to look for "as of [date before earnings]" to be sure the figures are pre-announcement.

**Alongside the release.** Supplemental items are gathered if available. The investor presentation, a PDF of the slides management showed on the call, is often posted on the investor relations site with the press release. Some companies also provide an Excel file of detailed metrics, to be looked for under "Supplemental Financial Information" or "Investor Data Sheet."

**Within ±1 day of the release.** The earnings call transcript must be dated in this range. Claude is to check the date on the transcript before using it, and the skill flags taking an old one unchecked as a common mistake.

**1-5 days after.** The SEC filing may appear this much later. It is found by ticker symbol on EDGAR (sec.gov/edgar/searchedgar/companysearch.html): the most recent 10-Q quarterly report for quarters 1-3, or the 10-K annual report for Q4.